**Checking before I add it: the Chatamatic plugin for Claude bundles two things, and one of them connects to an address on chatamatic.io. Correct?**

That is correct. The Claude marketplace listing for the Chatamatic plugin names two items under "What's included". One carries the same name as the plugin, Chatamatic, and connects to `mcp.chatamatic.io`. The other is called `comment-to-dm`, and its description says it is for setting up comment-to-DM and keyword DM campaigns with Chatamatic. In these campaigns, a person who comments or messages a keyword is sent your link, freebie or lead magnet by Chatamatic.